An IT administrator supports two groups that run different Claude Code versions against AWS. Neither group has configured a refresh command. When AWS rejects a request, only the group on the newer version reports messages that start with `AWS credentials expired or invalid` or `AWS authentication failed`, and she wonders whether the other group is set up wrongly.

The Claude Code version explains the gap. Before v2.1.273, both messages appeared only when `awsAuthRefresh` was configured, so users on an earlier version without it never saw them. From v2.1.273 on, the messages can appear without `awsAuthRefresh`.

Her help page should therefore cover both cases. Users with `awsAuthRefresh` set run the command named in the message, such as `aws sso login --profile myprofile`. Users without it refresh their own SSO sign-in, access keys, API key or proxy token.